**Q: Our cluster is shared by several teams. Could one of their pods use the Claude Enterprise MCP tunnel stack to get at our MCP servers?**

A: It could if it can reach the stack's proxy. The proxy doesn't authenticate its caller, so any process with a path to it also has a path to your MCP servers.

In the Helm chart, look for the name `gateway`. The chart uses it for the proxy and for the pods, each of which runs the tunnel client and the proxy.

The chart includes a NetworkPolicy that blocks all ingress to those pods, but that holds only if your cluster's network plugin enforces it. Having the policy installed doesn't establish that, so check that your plugin does enforce it.